Adding an organization's own directions to the false positive filtering instructions is one way to tailor the security review that runs inside Claude Code. Although the default `/security-review` command is meant to suit most cases, a project can keep a customized version in its `.claude/commands/` folder. The starting point is found in the anthropics/claude-code-security-review repository at `.claude/commands/security-review.md`: copy that `security-review.md` file into the project's folder, then edit it.